Two product teams at a bicycle maker upgraded their Claude projects in the same week. In the spending report by `cost_code` label, the frames team's total looks continuous, while part of the e-bike team's usage shows no label at all.

An upgrade gives a classic project (one that bundles chats, with a `claude_proj_` ID) a second project with a `chan_` ID. In a report by project tag from the beta usage and cost analytics API (header `analytics-usage-cost-2026-08-24`), the result depends on whether the upgrade copied the classic project's tags. If it did, usage under both IDs shares one tag value until a tag changes on one of them. If it didn't, usage under the `chan_` ID from before a tag is set on that ID has no tag value.

The e-bike team should tag its `chan_` project. An empty entry finds usage with no value:

```
tags[claude_project][cost_code][]=
```